**Members got a plugin version our pipeline never promoted. How?**

*The plugin is pinned through the Claude Enterprise Plugins API, and as I understood it, a pinned plugin only changes when CI says so.*

That understanding is right only for your own uploads. Pinning, done by setting `served_version_id`, always holds those back: each one is stored and is not served until you promote it. The pin does not always hold back a version that an administrator saves in claude.ai, and such a version can become the served one.

Have the pipeline keep the ID of every version it sets. On each run, it should send `POST /v1/organizations/plugins/{plugin_id}` with the `served_version_id` you actually want, taken from that record and not from the plugin's current value.